Priya designs a pipeline in which refused Claude Fable 5 requests go into a queue. A separate worker, running under another team's workspace, drains the queue every hour and resends each item to Claude Opus 4.8 along with the credit saved from the refusal.

That design breaks two conditions. The credit is the `fallback_credit_token`, which a Fable 5 request blocked by safety classifiers returns in `stop_details` so that the cached prefix is billed at the cache-read rate on the retry. It is valid only on requests that:

- go to Claude Opus 4.8,
- occur within 5 minutes of the blocked Fable 5 request, and
- originate from the same organization and workspace.

Priya should retry promptly after the block, from the workspace that sent the original request, with the `anthropic-beta: fallback-credit-2026-06-01` header and identical `system`, `messages` and `tools`.